Priya maintains a transcription bot that joins Zoom meetings from a Linux server, and Zoom has just shipped a newer version of the library it is built on. She wants an ordered way to upgrade without discovering breakage in the middle of a live call.

The partner-built Zoom plugin in the anthropics/knowledge-work-plugins repository includes a scenarios guide for the Meeting SDK on Linux, and it sets out five steps for when the SDK updates:

1. Read the release notes for breaking changes.
2. Check the header files for the actual method signatures.
3. Test compilation with `-Werror=deprecated`.
4. Update authentication if new token types were added.
5. Verify that the raw data flow still works.

The last step matters most for Priya, because her transcripts depend on raw audio reaching the bot.